Three sources can supply the URLs that a Claude Managed Agents agent's web_fetch tool is allowed to fetch: custom tool results, results from the web_search and web_fetch tools, and the text of user messages. In the Anthropic Terraform provider, each source has its own optional attribute, `client_tool_results`, `server_tool_results` and `user_input` respectively, and the default for every one of them is "all". They sit together in the `anthropic_beta_agent` resource under `tools.agent_toolset_20260401.configs.web_fetch.url_sources`. The fragment below turns off server tool results and leaves the other two at their defaults:

```terraform
url_sources = {
  server_tool_results = { none = {} }
}
```